**Stopping the Compose stack versus erasing it**

Self-hosted Claude Managed Agents can run on one machine as a Docker Compose stack: a server, its PostgreSQL database, and workers that run each session in its own sandbox container. This stack is meant for development, not production. There are two ways to take it down, and they differ in what survives.

The first is an ordinary stop. Run it in the terminal that you keep for `docker compose` commands:

```bash
docker compose down --remove-orphans
```

The containers are deleted. The database stays, and so do the volumes in which sessions keep their files.

The second is a permanent erase of agents, sessions and session files. It takes two commands in a fixed order, with the database going first and the session volumes second:

```bash
docker compose down --remove-orphans -v
docker volume rm $(docker volume ls -q --filter label=cma-server.project=cma-server)
```

The first line differs from an ordinary stop only by the `-v` flag. The second line selects the session volumes by label and removes them.

That label filter ends in a project name, `cma-server`. Anyone who set their own Compose project name has two things to do before erasing. They export the name as `COMPOSE_PROJECT_NAME`, and they put it in place of the `cma-server` that follows `project=` in the filter. The `cma-server` at the start of the label key, in `label=cma-server.project`, is not the part to change. Skipping these two adjustments is dangerous, because the commands can then delete data that belongs to a different stack.